**Comparison: written prompts and checkboxes in the Claude Quickstarts pull request template**

The file `.github/pull_request_template.md` in the anthropics/claude-quickstarts repository on GitHub gathers information from contributors in two ways. Some of its six sections use an HTML comment that prompts for free-form content, some use checkboxes, and one combines both.

| Section | Comment prompt | Checkboxes |
|---|---|---|
| Description | "Describe the changes you've made" | None |
| Quickstart | None | Four |
| Type of Change | None | Five |
| Testing | "Describe the testing you've done" | Three |
| Screenshots | "If applicable, add screenshots to help explain your changes" | None |
| Additional Notes | "Add any additional context or notes about the changes" | None |

Description, Screenshots and Additional Notes consist of a heading and a prompt only. Of these three, Screenshots is the one whose prompt carries a condition, since it asks for images only if applicable.

Quickstart sits at the other end, with boxes and no comment. A quickstart is one of the repository's starter projects for building on the Claude API, and the list names the Computer Use Demo, the Customer Support Agent and the Financial Data Analyst, followed by N/A.

Testing is the only section that has both a comment prompt and a checklist. Contributors are asked to describe how they tested the change, and they can also check any of three statements: "Added/updated unit tests," "Tested manually" and "Verified in development environment."